**Will the business think it's talking to a human when PlaceCall calls?**

No, the business is told at the start. Each call made by PlaceCall, the Claude marketplace plugin that phones US businesses on a user's behalf, opens with two disclosures. One is that the caller is an AI assistant. The other is that the line is recorded. This opening applies to every call, whether the purpose is booking a table, confirming hours or asking a question, so whoever picks up hears both points before the conversation moves on to your request.